Priority Tier should be left out of your capacity plans for Claude Opus 5.6. If you have a commitment, the migration checklist for Messages API code says to plan capacity without Priority Tier. The item is listed for five starting models: Claude Opus 4.8, Claude Opus 4.7, Claude Opus 4.6, Claude Opus 4.5 and Claude Opus 4.1.